A memory store directory that a self-hosted Claude Managed Agents worker won't sync, and that remains on disk after the worker is done with the session, may have lost its tie to the store. The worker behaves this way when the directory still holds files but its marker file is missing or has been changed. That marker, present in each store directory and meant to stay untouched, is named `.anthropic-memory-store`. Self-hosted memory stores are a beta feature.